**I'm pretty new to Claude Code. If a conversation gets really long and I want to start over without losing my place, what does Long Session give me, and when should I use it?**

The Long Session plugin, listed on the Claude marketplace, includes `handoff` for this case. It writes a handoff document, or updates one, so that a fresh Claude Code session can continue the current work without the conversation you are in now. Two moments for using `handoff` are when the long-session hook says that the context is large and before executing a plan. The hooks in Long Session are pieces that run at set events, such as after a tool call or when a prompt is submitted.